**Q: What happens if I skip `toolChoice` in MCP sampling? I've been sending it on every request, figuring clients without tool support would just ignore it.**

They won't ignore it. In the Model Context Protocol's `sampling/createMessage` request (a server asking the client to sample an LLM), the client MUST return an error if `toolChoice` is provided but `ClientCapabilities.sampling.tools` is not declared. Include the field only for clients that declare that capability.

Skipping it is allowed, because `toolChoice` is optional. It controls how the model uses tools, and when omitted it defaults to `{ mode: "auto" }`, the same as sending:

```json
"toolChoice": { "mode": "auto" }
```

These rules come from specification version 2026-07-28, in which sampling is deprecated (SEP-2577) and retained for at least twelve months.